**Coaching records reachable from Claude through Fysigo**

Workout logs, sleep and recovery, recipes, products, training programs, and clients with their assignments can all be worked with from Claude by someone running a Fysigo coaching practice. The same holds for peptide and supplement logs and schedules, which the marketplace listing describes as "member-entered". The tool that brings these areas into Claude is the Fysigo plugin, available only to users who are 18 or older.